**Q: So I ran a fix with the Claude Security plugin, and one finding came back with a note but no patch. What is that note supposed to tell me?**

A finding whose status is `declined` still gets an `F<n>.md` note, named for its finding id. The note says how many attempts were made and that none passed review by the panel of agents. The wording differs when the `confirmed` field is false: the note then says the review found the finding not exploitable as the report describes at this revision.

The note also gives the reason for declining, any claim not made with confidence, and the original recommendation. If the verifier reviewed a diff, you get the rejected attempt's diffstat as well.